A small team maintaining a payments plugin wants its Python coding agent to keep reading files while a slow test suite runs. At present, every lookup requested in the same turn sits behind the tests.

Async tools on the Claude Messages API fit, and they need no beta header of their own. Anthropic's example Python loop, based on the tutorial "Build an async tool loop", starts the tests when Claude calls `run_tests` and answers immediately with a running result:

```json
{
  "type": "tool_result",
  "tool_use_id": "toolu_01",
  "content": "Job 12: tests started and still running.",
  "status": "running"
}
```

A quick tool gets its final result right away, even in the middle of the test run. Whenever the loop answers calls, any late results that are ready, such as the test outcome, go in that same message. The wait tool also has to be declared in `tools`.